**Q: Just checking: if a product has been in stock but hasn't sold at all, inventory-planner won't put it on the reorder list, right? And are its figures in units or money?**

Right. The inventory-planner skill in Anthropic's small-business plugin tells Claude not to recommend reordering a zero-velocity item, which it defines as one with no units sold in 28 days. The skill puts it this way: "No sales means stop buying, not buy more." As for the figures, Claude is told not to report units without dollars, because the owner thinks in cash. Quantities therefore appear with their dollar cost beside them.